Encrypted database traffic is what a developer at a comic-book marketplace wanted when he added a parameter called `ssl` to the connection string of his listing-writing agent. Now he is preparing an upgrade of self-hosted Claude Managed Agents and going through each string line by line.

The parameter he needs is `sslmode`. In self-hosted Claude Managed Agents, TLS in a database connection string is set with `sslmode` instead of `ssl`. This is more than a style preference: it belongs to the set of connection string rules that must hold for the server to start. It applies whichever release you upgrade from, so being on a recent release gives no exemption.

He should look for `ssl` in each connection string in his database settings and express the TLS setting through `sslmode` in the new release's files, doing the work while the old release still runs.